Overdue invoices and failed subscription charges come from Stripe, which is pulled any time it is connected, while invoices and settlement timing come from PayPal. On the ledger side, calling `get_aged_receivables` in Xero gives aged receivables per contact along with invoice detail. Invoice dates, due dates and days outstanding appear in the QuickBooks accounts-receivable (AR) aging report, and NetSuite's AR aging is reached through reports and SuiteQL. This division of data is set out by the invoice-chase skill in Anthropic's Small Business plugin.